Usage of a customer-review summarizer has outgrown its developer's $100 USD monthly allowance from Claude Max. She wants to move up mid-cycle but wonders whether she should wait for her renewal date to see any extra funds.

Upgrading from Max to Ultra gives prorated Claude API credits right away, followed by $200 USD each billing cycle. She doesn't have to time the change to her renewal to receive something immediately.

The timing differs for subscriptions through Google Play. There, the $200 USD credit arrives later, by the next renewal at the latest. If she subscribes that way, she shouldn't schedule heavy summarizing runs on the assumption that the $200 has landed. The **Promotional credits** section of the Console Billing page (`platform.claude.com/spending/billing`) shows what has arrived.